**How to turn on Claude Security and connect your first repositories**

Claude Security is a capability built into Claude that continuously watches codebases for security vulnerabilities and suggests patches for human review. It is in beta for users on Enterprise plans. Setup has three stages.

**1. Confirm the plan and seats.** The organization needs an active Claude Enterprise plan. Every person who will use Claude Security needs a seat that includes Claude Code. If the Enterprise plan is seat-based, usage credits must also be turned on.

**2. Enable the feature.** An owner does this in Organization settings > Claude Security, at claude.ai/admin-settings/claude-security. That owner's own seat must include Claude Code.

**3. Grant repository access.** The method depends on where the code is hosted.

- *GitHub.com or GitHub Enterprise Server:* an owner installs the Claude GitHub App from github.com/apps/claude, then grants the app access to the repositories that should be scanned.
- *Another Git provider, such as GitLab, Azure DevOps or Bitbucket:* enter the repository's https address together with an auth token that can read the repository.

For the second route, the address has a strict format. Write it in lower case and leave out any user name, password, query or port:

```
https://gitlab.com/group/project
```

The auth token is entered alongside the address, so the address itself carries no credentials.